**After a customer links their Claude organization, I assume I collect their API key and call Claude with it. Right?**

No. In Linked billing (beta on the Claude API), your back end keeps calling as itself. Once the customer has approved your OAuth app, you send Claude API requests as your own operator service account, and each request that should bill the customer names that customer's user profile. A user profile is the record in your organization that represents the customer, with an ID such as `uprof_01HV9Z`. Anthropic reads the profile's ID on the request to determine whom to bill. The caller is therefore your service account for every customer, and the profile ID is the part that differs from one customer to the next.